An explicit yes to the question of attorney review is required before a non-lawyer using Anthropic's claude-for-legal litigation-legal plugin gets past the point of responding to a subpoena. Responding means serving objections, producing documents, appearing for deposition or moving to quash; triage, scoping and internal calendaring stay ungated. Claude is instructed to learn the role from `## Who's using this` in `~/.claude/plugins/config/claude-for-legal/litigation-legal/CLAUDE.md`. The gate belongs to Step 9, Hand off, of the subpoena-triage skill.